**What process actually runs inside the pods that `cma-sandboxes` starts, and are there feature gaps I should know about?**

Each sandbox pod runs the `ant` CLI worker. Two points matter when you plan a Claude Managed Agents (beta) deployment on this Helm chart. Memory stores work, and they use the default sync settings. Custom tools are the gap: pods started by the chart don't support them. Check your agent's definition before you adopt the chart, since an agent that depends on custom tools won't have them there, while one that needs a memory store with default syncing is covered.